An Anthropic service account, the non-human identity that workloads use with the Claude API, always belongs to its organization's default workspace. Acting in any other workspace requires adding the service account as a member of that workspace. The membership requirement covers federated tokens from Workload Identity Federation and also service account keys that are scoped to the organization.